A marketing director has thirty minutes booked with an attorney about an upcoming feature launch and doesn't want to spend them explaining background. She needs something short to hand over.

The launch-review skill of the product-legal plugin, in Anthropic's claude-for-legal GitHub repository, provides for this. When the user's role in the plugin config is Non-lawyer, the skill has Claude ask, before any "Clear to ship" or "Ship with conditions" call, whether the launch has been reviewed with an attorney. If the answer is no, Claude is told to generate a 1-page brief to bring to one.

The brief covers five things: the launch, the findings by category, any open questions, the residual risk after conditions, and the three things to ask the attorney before the launch goes out. Claude does not move on to either clearing call until she gives an explicit yes.